`CMA_WORKFLOWS__ENABLED` is the environment variable form of `workflows.enabled`, the switch for dynamic workflows on a self-hosted Claude Managed Agents server. Its default is `true`, which lets agents start workflow runs. A value of `false` takes that ability away, and it does more than block new runs: any agent that has workflows can no longer start a session. The setting belongs in the server's YAML settings file, which is `compose.config.yaml` under Docker Compose and the `server.config` value of the server Helm chart on Kubernetes.